**Q: About to send our first customer the Linked billing approval link. Anything to verify in the Claude Console first?**

Open the app's page and confirm these for the Linked billing beta:

* No warning says that the app can't authenticate.
* **Client authentication** shows your identity provider, its **Expected audience**, the operator service account, and the default workspace.
* **Permissions** shows `billing:attribution` turned on under **Billing**.
* **Permissions** also shows **Offline access** turned on, if you chose refresh tokens.

Then hold off briefly. A saved change can need a few minutes to reach `auth.claude.com`, Anthropic's authorization server, so wait that long after your last edit before linking.